A developer who wants working TypeScript code with the looser tool schema types, which bring Model Context Protocol (MCP) tools closer to full JSON Schema 2020-12, can look at the reference implementation made for proposal SEP-2106 (created 2026-01-06, status Final). It relaxes the types of `inputSchema`, `outputSchema` and `structuredContent`, which hold a tool's argument schema, result schema and structured result. On GitHub the branch is `olaservo/typescript-sdk@sep-834-v1x`, and the npm release is `@olaservo/mcp-sdk@1.25.2-sep834.4`. Protocol changes made after finalization are absent from the proposal and appear in the current specification instead.